**Q: What results have customers actually reported from using Claude in a small business?**

Anthropic's Claude for small business page quotes several customers, and the figures are those customers' own claims. One said, "We got about $180,000 back in shipping overcharges." Another said Cowork was saving them over 21 hours a week. A third said, "What used to take me 120 hours now takes me five minutes with Claude Code." A fourth reported that dashboards that would take weeks or months can now be built in a day or two. The testimonial from Chief of Minds said work that used to take its team two days is now turned around in hours, with the same quality its partners expect.